**Q: `slch_…`, `slws_…`, `T01…`, `C05…`. Four ID formats in one Claude Tag integration. Which goes where?**

They fall into two families in the Claude Tag API (beta, Claude Enterprise only).

The API's own identifier is the top-level `id`: something like `slws_011CZkZnWa7xPc3uJfZe5LgT` on a `slack_workspace` object, or `slch_011CZkZmRt4vNq8sHbYw2KdX` on a `slack_channel` object.

Slack's identifiers are nested under `slack`: `workspace_id`, such as `T01ABCD2EFG`, and `channel_id`, such as `C05HJKL6MNP`.

Use Slack's pair when you set up a channel. After that, send the API's `id`, not Slack's ID, to change the channel's Claude Tag settings. Saving the `id` from the setup response gives you what those later changes need.